**Q: Does `mcp_directory_server_created` in the Claude Compliance API mean our MCP server listing went live?**

No. In the activity feed at `GET /v1/compliance/activities`, `mcp_directory_server_created` records that the organization created a draft MCP (Model Context Protocol) directory listing. Publication of an approved listing is a different activity type, `mcp_directory_server_published`.

At the other end of a listing's life, `mcp_directory_server_deleted` records that the organization deleted its MCP directory listing. The created and deleted activities both identify the listing by `mcp_directory_server_id`, a string holding the listing's tagged ID, so that field links a draft's creation to its later deletion. Neither type is the same as `mcp_server_created`, which records an MCP server being added to the organization.